**Noticing helper agents and workspace changes**

A platform administrator runs a coding agent that hands work to helper agents and moves between folders. She polls the file system on a timer to learn what changed, and she has no view of the helpers at all. Because the agent is built on the TypeScript Agent SDK, she can use hooks, callbacks tied to the events named in the `HookEvent` type.

For helper agents, tasks and elicitation, `HookEvent` includes `SubagentStart`, `SubagentStop`, `TeammateIdle`, `TaskCreated`, `TaskCompleted`, `Elicitation` and `ElicitationResult`.

For configuration and the workspace, it includes `ConfigChange`, `DirectoryAdded`, `WorktreeCreate`, `WorktreeRemove`, `InstructionsLoaded`, `CwdChanged` and `FileChanged`.

Every one of these events has an input type named after it, such as `SubagentStartHookInput` or `FileChangedHookInput`. All of them extend `BaseHookInput`, so her callback always receives `session_id`, `transcript_path` and `cwd`.